A language model's context window acts as its "working memory": the amount of text it can look back on and reference as it generates new text. It should not be confused with the large corpus of data the model was trained on. Size has practical effects. A larger window lets the model process and respond to longer, more complex prompts, whereas a smaller one might limit its handling of long prompts or its coherence over extended conversations.